**Q: No search connectors here. What will the `/ip-legal:clearance` memo say about that?**

It will say so plainly. When no search was run, the memo from this trademark triage skill in the ip-legal plugin of Anthropic's claude-for-legal repository states, in bold, "No database search was run." It goes on to say that the triage did not hit TESS, Solve Intelligence, Descrybe, CourtListener, state registries, Madrid/WIPO, or any common law or unregistered-mark sources. The passage ends with this requirement: "A knockout or full search across those databases is required before any conclusion about availability." The statement appears in the memo's Similar marks check section.